**Per-tool allow and deny rules for remote MCP servers**

A host built on the Claude Agent SDK for TypeScript can feed tool-by-tool permission values for a remote MCP (Model Context Protocol) server into the allow/deny rules of the session. Release 0.2.111 enabled this for http and sse server entries sent through the `mcp_set_servers` control request. Each such entry could carry the values under the name `permission_policy`.